Halfway through building a veterinary clinic's assistant in Java, a developer has two classes called `MessageCreateParams` in the autocomplete list and has been picking one by trial and error. The Claude API Java SDK defines that class twice, and the right import follows from the client path that a feature needs.

Only three features in the developer's plan go through the beta path, `client.beta().messages()`, with types from `com.anthropic.models.beta.messages`: context editing, the MCP connector and task budgets.

The rest are non-beta, the side served by `client.messages()` and `com.anthropic.models.messages`: user profiles, Agent Skills, cache diagnostics, generated files, the memory tool, programmatic tool calling, strict tool use, tool search and web search. A request that adds the memory tool therefore imports the non-beta `MessageCreateParams`, while one that sets a task budget imports the beta class.